**What is `memory_prefix`?**

*Saw `type: "memory_prefix"` in results from `client.beta.memory_stores.memories.list`. Corrupt memory?*

Nothing is corrupt. In Claude Managed Agents, a memory store (public beta) holds text files addressed by path, and the Python SDK's `client.beta.memory_stores.memories.list(store_id, ...)` returns two kinds of entries for it. A `Memory` entry has `type: "memory"` and represents one stored text file. A `MemoryPrefix` entry has `type: "memory_prefix"` and is a directory-like node that shows up when you list hierarchically. It carries just a `path`, so there is no content, size or hash to read from it.

Think of the result as a folder listing in which files and subfolders appear side by side. Check each entry's `type` before you treat it as a memory.